**Where do I control who is allowed to sign in through my Claude Console OAuth app, and what should I watch for when preparing it for connector sign-up?**

The setting is **Who can link**, on the app's **Settings** tab. What you do next in the beta connector sign-up setup depends on its value. If it reads **Test users only**, add the people who will be your test users. If it reads **Limited to your organization**, the step is to open the app to other people, and that has a side effect: members of your organization who aren't test users can be blocked from signing in until Anthropic approves the app.